Infobip Documentation is a plugin listed on the Claude marketplace, at claude.com/marketplace/plugins/infobip-documentation. Its function, in the words of its listing, is to "Search and browse Infobip docs from Claude". A person who adds the plugin can look through the documentation published by Infobip while working in Claude. The listing carries an "Add to Claude" link for that step.